**How adaptive thinking sizes its effort to a request**

Adaptive thinking lets the request determine how much Claude reasons before answering. With a model such as Claude Opus 5.6, a question about a single fact gets little thinking or none at all, while a tricky bug gets lengthy thinking. In a Claude Messages API request, the mode is selected through the `thinking` parameter:

```json
{"thinking": {"type": "adaptive"}}
```